If a firewall change request for a Claude Enterprise MCP tunnel lists inbound rules, those lines can be removed, because the deployment requires none. What the request does need is working DNS plus outbound access for each component that reaches out, such as the tunnel client on 443 TCP to Anthropic's relay hostnames. DNS and outbound connections cover the firewall needs of the tunnel stack.